When a prompt instructs Claude to reply with only a number, scoring needs nothing more than a string comparison. The leg-counting eval in the Claude Cookbook's "Building evals" recipe (March 3, 2024) works this way: its reference answers, called golden answers, are the strings "2", "0" and "5", and an output passes only if it is identical to its reference. The Python equality check sits in a function called `grade_completion`.

```python
def grade_completion(output, golden_answer):
    return output == golden_answer

grade_completion("5", "5")  # True
```